Claude Fable 5.2 follows style rules in a prompt closely. One result is that a hard limit on sentence length can make the model's prose choppy. The effect needs no code change to appear: a prompt carried over with such a rule is enough. When reviewing prompts and harnesses that were designed for earlier models, look for strict caps on sentence length before using them with Claude Fable 5.2.